**Keeping a homeowner informed during a solar quote**

A solar installer's website has Claude work out a panel layout and price estimate while the visitor waits. The developer wants the page to show how the job is going and has considered a second request whose only purpose is to produce status text.

Progress updates, part of thinking on the Claude API, are the feature to examine first. They are blocks, and two things about them are defined: where they sit and how they stream. One condition decides whether they are available at all, because only the models that support progress updates write them.

The developer starts by confirming that the site's model is one that writes progress updates. Next comes code that reads the blocks according to their documented position and streaming behavior and feeds the status line. For a model without support, the page cannot depend on these blocks.